`/mnt/memory/<store>/` holds the local copy of one memory store attached to a session in a self-hosted Claude Managed Agents sandbox (beta). The worker creates one such directory per store on claiming the session, then removes them when it finishes with the session or is stopped gracefully. Removal affects the local copies only, and the memories stay in the store. To get a directory's full path, for example `/mnt/memory/user-preferences/`, read `mount_path` on the session's memory store resource (Java and PHP: `mountPath`; C# and Go: `MountPath`).